One built-in piece of Claude Code that users can now switch off or swap for a replacement is /diff. Anthropic's announcement of mods, the small TypeScript functions that let users change how Claude Code behaves, says: "The built-in /diff is now a mod you can turn off or replace."